`onReceiveQueryAnswer(IMeetingAICompanionQueryItem*)` is the Zoom Meeting SDK for Windows callback that delivers answers from AI Query, the AI Companion Q&A feature. The item provides `GetQueryID()`, `GetQustionContent()`, `GetAnswerContent()` and `GetTimeStamp()`, the last returning a `time_t`. The question getter is spelled `GetQustionContent` in the Zoom plugin's AI Companion example in anthropics/knowledge-work-plugins.

```cpp
void onReceiveQueryAnswer(IMeetingAICompanionQueryItem* pQueryItem) override {
    if (pQueryItem) {
        const zchar_t* queryId = pQueryItem->GetQueryID();
        const zchar_t* question = pQueryItem->GetQustionContent();
        const zchar_t* answer = pQueryItem->GetAnswerContent();
        time_t timestamp = pQueryItem->GetTimeStamp();
    }
}
```